Separating understanding agents from writing agents is one of three design choices behind a product that has Claude produce fully branded documentation sites. The other two are clean context windows (a context window being the material an agent has in view as it works) and sandboxed agents equipped with unix tools. These three choices make up the multi-agent architecture presented at Code with Claude in the session called "Designing multi-agent systems: when to split, when to sandbox, what to ship".